**We tuned effort carefully for Claude Fable 5.1 and landed on `medium`. I'd planned to benchmark Claude Fable 5.2 at `medium` only, for a like-for-like comparison. Reasonable?**

One level is too narrow. After moving from Claude Fable 5.1 to Claude Fable 5.2, rerun your evals with an effort sweep, meaning the same tests repeated across effort levels. Begin the sweep at `high`, the default for Claude Fable 5.2.

The effort parameter controls thinking depth, and adaptive thinking is always on for this model. Behavior varies by level: Claude Fable 5.2 thinks before almost every reply at `high` and above, while at `low` and `medium` it more often ends a turn before a long, multistep task is finished. Get the `high` results first, then compare `medium` against them.